Marcus administers Slack for a marketing agency on a Claude Enterprise plan. Two account managers both message Claude privately in Slack every day, yet only one of them has those chats in the per-person spending export.

The export uses the legacy `GET /v1/organizations/analytics/user_cost_report` endpoint, called with a `read:analytics` API key. Claude in Slack is called Claude Tag, and this report includes its one-to-one direct messages under the product `claude-tag`. The condition is that the member has connected a Claude account; direct messages from members who have not done so are absent. Marcus should check whether the missing manager has connected one.

Adding `group_by[]=product` breaks each user's row out by product, which makes the `claude-tag` rows visible. Claude Tag usage in Slack channels has no user account and is left out of this report. `GET /v1/organizations/analytics/cost_report` with `group_by[]=product` shows all cost by product.